**Our team lives in Slack, though a few people prefer email. Does the contract summary change depending on where it goes?**

It does for Slack. The stakeholder-summary skill, found in the commercial-legal plugin of Anthropic's claude-for-legal repository, sends the summary to the stakeholder through whichever channel the plugin's config file specifies, at `~/.claude/plugins/config/claude-for-legal/commercial-legal/CLAUDE.md`. When that channel is Slack, Claude is told to keep the message under 150 words. For email, the skill's standard format is used as-is: a title line with the verdict, two paragraphs, a checklist and an approval line.